The scope of Enterprise Frontier Safeguards (EFS) on Google Cloud's Agent Platform is defined by a list in the setup guide, which comes from the Anthropic account team. EFS, a beta feature, covers the endpoints and models on that list and no others. Batch prediction is a stated exclusion: EFS does not cover it. The encrypted copies that EFS keeps in the customer's Cloud Storage buckets are of covered prompts and responses.